**How to use the terminal additions in Claude Code 2.1.348, with notes for Windows**

*Select text in fullscreen mode.* With the prompt empty, press `Shift+Left`. A cursor appears, and you select from it.

*Open a link in fullscreen mode.* Bring that cursor onto the link and press `Ctrl+]`, which opens the link under it.

*Attach a note to a permission prompt in screen reader mode.* Select an option first, then press Tab to reach the note field.

*Allow a blocked command for longer.* After auto mode blocks a command, Claude Code shows a prompt. In 2.1.348 a command containing pipes or `&&` can be allowed there for the whole session; before, it could be allowed only once. Separately, in `claude -p` and `dontAsk` mode, Claude runs a program directly when a permission rule allows it but not through `xargs`.

Windows users have two more items to know about.

*The home folder check has limits.* Claude Code refuses an `rm` of your home folder when it is typed directly in a Git Bash command. The check does not catch the same `rm` in a script, in `bash -c` or in PowerShell.

*Faster Bash on some slow PCs changes `ssh`.* Version 2.1.348 sped up Bash commands on some slow PCs where Git Bash needs more than 10 seconds to start. On those machines, `ssh` now requires an SSH agent for any key that has a passphrase.